Upgrading only the executor to `claude-mythos-5-2` while its advisor still points at Claude Fable 5.1 or Claude Mythos 5.1 produces a 400 error. A Claude Mythos 5.2 executor takes just two models as its advisor: Claude Mythos 5.2 itself and Claude Fable 5.2. The fix is to set the `model` value in the advisor tool (beta) to either `claude-fable-5-2` or `claude-mythos-5-2`.